A QA engineer has Claude testing a web dashboard. Clicking, typing and screenshots all work right away, yet Claude has no way to look at the script errors behind a dead button, even though the engineer's automation can capture them.

The explanation lies in the defaults of the browser use tool (`browser_toolset_20260801`). Each operation in this toolset, called a member, has an `enabled` field inside the entry's `configs` object, and that field controls whether Claude is offered the member. It defaults to `true` for most members and to `false` for four optional ones: `file_upload`, `javascript_exec`, `read_console` and `read_network`.

To give Claude the console's log, warning and error lines, the engineer switches that member on:

```json
{
  "type": "browser_toolset_20260801",
  "configs": {
    "read_console": { "enabled": true }
  }
}
```

The other three optional members stay off until they are enabled the same way.